**Q: I've worked with the QuickBooks connector before. Any traps when the Small Business plugin's content-strategy skill pulls sales from it?**

One trap is called out explicitly: the summary fields. Anthropic's content-strategy skill has Claude fetch invoice line items via `profit_loss_quickbooks_account`, with industry context set by an earlier pre-flight check of the business profile. Claude is to read either the rows of the response or its `monthlyBreakdown`. The skill warns never to read the summary fields, because the response's `totalExpenses` reports 0 against real rows. A figure taken from that summary would therefore contradict the line items, so the analysis relies on the row-level or monthly data.